Starting a new Claude Agent SDK project with the Agent SDK Dev plugin involves four decisions: the language (TypeScript or Python), the name of the project, the type of agent, and the starting point. The plugin, which is listed on the Claude plugin marketplace, gathers these answers from the developer through interactive prompts and creates the project. The command that begins this process is the following:

```
/new-sdk-app
```